**Learning to write MCP servers and clients in Python**

Building both sides of a Model Context Protocol (MCP) connection, the server and the client, can be learned from the ground up in about an hour using the Python SDK. The training comes as 10 lessons plus one quiz, which makes it the shortest of the three starting courses recommended for Claude Platform. Claude Academy publishes it under the title Introduction to Model Context Protocol.